An operations director at a logistics firm notices something odd. Some staff hide their chat windows when she walks by, and others have quit using Claude altogether. She had asked everyone to note AI's role in their work, and almost nobody does.

What she asked for is an AI diligence statement, a transparent record of how AI contributed plus acceptance of responsibility for the final product. The practice depends on people feeling safe to write one. Disclosure can feel risky for several reasons: policies are unclear, colleagues are judgmental, or people fear their work will seem less valuable. Under those conditions employees either give up AI or stop being honest about it, and both results are worse than open use. Before pressing for more statements, the director needs to find out which of these fears is at work and address it.